**Q: Our agent drafts support replies in a web app. How do I make a person sign off before Claude hits Send?** *My callback gates `javascript_exec` and `file_upload`, and it never prompts on sends.*

Sending has no member of its own. In the browser toolset class (beta, Claude Python and TypeScript SDKs), sent messages, purchases and accepted terms all happen through ordinary members (browser actions) such as `left_click` and `type`. The `confirm` approval callable sees those names, so it can't single out a send by name. Ask about those members as well:

```python
import json

GATED = {"javascript_exec", "file_upload", "left_click", "type"}

def confirm(context):
    if context.member not in GATED:
        return True
    page = json.dumps(context.tab_url, ensure_ascii=True)
    detail = json.dumps(context.input.to_dict(), ensure_ascii=True, indent=2)
    return ask_user(f"Allow {context.member} on {page}?\n{detail}")  # your prompt
```

This version prompts on every `left_click` and `type` call, harmless ones included.